**What should I expect when sending pictures to Claude through the Google-managed service on Google Cloud? My requests were originally written for the Claude API.**

Image input works there: Claude Models on Google Cloud (Google managed) supports vision through the Messages API for all Claude models. Two differences from the Claude API affect ported code.

First, only base64 image sources are accepted. Any `image` content block that relies on a URL or on a `file_id` from the Files API needs rewriting to embed base64-encoded data. Second, the request size limit is lower than the Claude API's. A request packed with images that fit on the Claude API isn't guaranteed to fit here, so test your largest payloads after the move.